**Q: Three teams, three ways of handling Claude refusals. We all want the retry of a fast mode request to run at standard speed. Can we share one setting?**

A: No, each method needs its own.

- **Server-side fallback** (the API tries the models in `fallbacks`): write `speed: "standard"` on the entry. A `null` also works under the `server-side-fallback-2026-07-01` beta, but `server-side-fallback-2026-06-01` reads it as not set.
- **Client-side fallback** (the SDK middleware retries): give each entry a `null` speed, such as `{"model": model, "speed": None}` in Python. Don't use `"standard"` here.
- **A retry in your own code**: delete `speed` from the request before resending it.

Copying the server-side value into a middleware entry is the mistake to watch for when teams trade configuration.